# How to sequence a Cowork (local mode) rollout under the HIPAA configuration

Cowork (local mode) means local Cowork sessions in Claude Desktop. In a Claude Enterprise organization, the Primary Owner applies the HIPAA configuration, and the IT or security administrator prepares members' macOS and Windows computers. Anthropic recommends finishing the preparation first. These steps are for the administrator.

**Before the configuration is applied**

1. Arrange three requests with an Owner of your Claude organization early: the organization ID for the Claude Desktop policy (settings that your device management tool installs on each computer), the Cowork network setting that limits network access for Cowork shell commands, and the later check that Cowork is on.
2. Ask members to back up local work. Once the configuration is applied, their computers can permanently delete Cowork (local mode) tasks that have been inactive for 30 days, or for the cleanup period you set.
3. Update Claude Desktop to v2.19675.0 or later. Anthropic's servers reject requests from versions below the minimum for organizations with the HIPAA configuration.
4. Allow the Anthropic hosts in the Claude Desktop network access requirements through your proxy and firewall, over HTTPS on port 443. This setup depends on three of them: `claude.ai`, `api.anthropic.com` and `downloads.claude.ai`.

**After the Primary Owner applies it**

5. Have the Owner check that Cowork is on, because applying the configuration can turn it off.
6. Confirm the HIPAA configuration in Claude Desktop.

**Afterward**

Keep Claude Desktop current, since Anthropic raises the minimum version over time.